**What fields come back from a Claude Messages API call?**

*I'm writing a parser for responses. What shape should I expect?*

A Messages API response from `claude-opus-5-6` to a simple greeting looks like this:

```json
{
  "id": "msg_01XFDUDYJgAACzvnptvVoYEL",
  "type": "message",
  "role": "assistant",
  "content": [
    {
      "type": "text",
      "text": "Hello!"
    }
  ],
  "model": "claude-opus-5-6",
  "stop_reason": "end_turn",
  "stop_sequence": null,
  "usage": {
    "input_tokens": 12,
    "output_tokens": 6
  }
}
```

The reply lives in `content`, an array of blocks, here one `text` block. The object identifies itself with `id`, `type` (`"message"`), `role` (`"assistant"`) and `model`. Check `stop_reason` for why the response ended; it is `"end_turn"` in this case, and `stop_sequence` is `null`. Token counts sit under `usage`, as `input_tokens` and `output_tokens`.